**`tool_choice={"type": "none"}` on the Claude API**

`tool_choice={"type": "none"}`, passed together with `tools` on a Claude API request, makes Claude answer in prose without calling a tool. The tool definitions remain part of the request, so they stay in the prompt prefix that prompt caching stores and reuses across calls. An example with Anthropic's Python SDK and top-level auto caching:

```python
r = client.messages.create(
    model=MODEL,
    max_tokens=512,
    system=SYSTEM_PROMPT,
    tools=TOOLS,
    tool_choice={"type": "none"},
    messages=messages,
    cache_control={"type": "ephemeral"},
)
```